Path patterns, listed in a Claude Tag domain entry's `path_patterns` field, are RE2 regular expressions tested against the request's decoded path. The query string is excluded from the comparison. An unanchored pattern can hit anywhere: `/docs` catches `/docs`, `/docs-old` and `/private/docs/plan`. This body for the Claude Tag API (beta, Claude Enterprise only) anchors the pattern, selecting paths under `/docs/` but not `/docs` itself:

```json
{
  "match": {"hosts": ["example.com"], "path_patterns": ["^/docs/"]},
  "action": {"type": "allow"}
}
```